When an audit calls for a Claude Console organization's activity records, check the creation time of the Console Admin API key that will fetch them. The key that can read those records, known as the Activity Feed, is one made after the feature that serves them was turned on. That feature is the Compliance API, whose purpose is reading records for audits.